A backend engineer at a retailer holds her Zoom bot's client ID and secret but can't yet send anything, because the messaging call expects an access token.

The chatbot example in the Zoom plugin, a partner-built Claude plugin in the anthropics/knowledge-work-plugins repository, gets that token through the OAuth client_credentials flow. Its `getChatbotToken()` function in `utils/auth.js` base64-encodes `client_id:client_secret` and posts it as Basic authorization:

```javascript
const credentials = Buffer.from(
  `${process.env.ZOOM_CLIENT_ID}:${process.env.ZOOM_CLIENT_SECRET}`
).toString('base64');

const response = await fetch('https://zoom.us/oauth/token', {
  method: 'POST',
  headers: {
    'Authorization': `Basic ${credentials}`,
    'Content-Type': 'application/x-www-form-urlencoded',
  },
  body: 'grant_type=client_credentials'
});
```

The body is form-encoded and carries only the grant type. On success the function parses the JSON response and returns `data.access_token`. If the response is not OK, it throws an error beginning `Token error:` followed by Zoom's `error_description` or `error` value, which gives her a starting point for debugging.